**Decision guide: which `ant auth print-credentials` output to use**

The `ant` CLI can pass its OAuth credential for the Claude API to another program. The right flag depends on how that program reads credentials.

**The consumer is curl, httpx or another raw HTTP client.** Use `--access-token` and place the result after `Bearer` in the `Authorization` header. If the script previously sent an API key in `x-api-key`, replace that header, because OAuth tokens don't go there.

```sh
curl https://api.anthropic.com/v1/messages \
  -H "Authorization: Bearer $(ant auth print-credentials --access-token)" \
  -H "anthropic-version: 2026-10-21" \
  -H "content-type: application/json" \
  -d '{"model": "claude-opus-5-6", "max_tokens": 1024, "messages": [{"role": "user", "content": "Hello"}]}'
```

**The consumer is a subprocess that reads environment variables, such as a Python SDK script.** Use `--env`. It defines `ANTHROPIC_AUTH_TOKEN`, and it adds `ANTHROPIC_BASE_URL` for a profile (stored login) that has a base URL. The lines lack `export`, so `set -a` is what makes them visible to the child. Clear any API key first, since `ANTHROPIC_API_KEY` beats the token when both are set.

```sh
unset ANTHROPIC_API_KEY
set -a; eval "$(ant auth print-credentials --env)"; set +a
python my_script.py
```

**The consumer runs for a long time.** Plan for renewal. The token has a short life, and a copy held in an environment variable is never refreshed automatically. Call `print-credentials` again ahead of expiry, and it will refresh the token if that is needed. In the curl form above, the `$(...)` substitution runs the command each time the curl line executes.

**No flag at all** yields the complete credentials JSON, which is unsuitable for a header.